**Q: Caylent Accelerate was on the Claude Agent SDK from version one, right?**

It wasn't. The first version of Accelerate, the agentic delivery system from AWS consultancy Caylent, ran on a homegrown harness. That harness proved the concept, but it was brittle: custom orchestration code that was hard to maintain and slow to extend.

Caylent then rebuilt Accelerate on the Claude Agent SDK, a collection of tools that helps developers build agents on top of Claude Code. With the rebuild, Accelerate adopted the same agent loop and tool infrastructure that powers Claude Code.